The executive-sponsor variant of the Claude Code launch announcement, part of the Claude Code communications kit, is deliberately stripped to one ask: spend ten minutes to install Claude Code and run it on one real task. It contains no feature tour and no FAQ. The executive's job is to make that request land the same day. Explaining how things work is left to the standard org-wide announcement and the `#claude-code` channel.